**Two 400s in a row from Claude Sonnet 5.6: first with `['type' => 'enabled', 'budgetTokens' => 4000]`, then with `['type' => 'disabled']`. Is the Anthropic PHP SDK mangling my array?**

The SDK is fine. Both values are invalid for that model. On Claude Sonnet 5.6, Claude Opus 5.6 and Claude Opus 5.5, thinking is always on, so the API rejects a thinking budget with a 400, and it rejects `['type' => 'disabled']` with a 400 at every effort level. Lowering the effort won't make `disabled` pass.

Remove the `thinking:` argument, or send `['type' => 'adaptive']`, which amounts to the same thing. To change how deeply these models think, set the effort in the `outputConfig:` argument. On all three, that effort is `medium` unless you set another level.